Once a computer use loop accumulates its 21st image in a single request, every image faces a tighter cap on width and height. Captures up to 1920x1080 satisfy that cap. For captures that are too large for it, there are two options: shrink them ahead of their first submission, or, if older screenshots are being removed anyway, remove them frequently enough that the count never passes 20. The rule behind this is the stricter per-image limit that the Claude API sets for requests with more than 20 images.